`onUserHostChanged`, `onUserManagerChanged` and `onUserNameChanged` make up the host and manager event group in `BotDelegate`, the delegate class of the Zoom plugin's Linux example for the Zoom Video SDK. Every one of them receives an `IZoomVideoSDKUser*`. Only `onUserHostChanged` takes an additional `IZoomVideoSDKUserHelper*`, which comes first in its parameter list.

```cpp
// Host/manager events
virtual void onUserHostChanged(IZoomVideoSDKUserHelper* pUserHelper,
                              IZoomVideoSDKUser* pUser) override;
virtual void onUserManagerChanged(IZoomVideoSDKUser* pUser) override;
virtual void onUserNameChanged(IZoomVideoSDKUser* pUser) override;
```